**What releases 0.18.0 and earlier don't understand**

Editing configuration files covers only part of a return to self-hosted Claude Managed Agents 0.18.0 or earlier. These releases behave differently toward the systems around them and toward the database that a newer release has used.

*Authorization questions become coarser.* If you run your own authorization service, these releases ask it about a whole resource, such as a memory store, and never about a part of one. Consider a rule that allows a memory store and denies one part of it. The old release never asks the question that the denial answers. Before the rollback, change such a rule so that it denies the entire resource.

*Some access limits are ignored.* An environment's own list of hosts has no effect on these releases, and neither do changes to what a role may do. Move the enforcement of those limits to your firewall or identity provider.

*Connection pooling can stall them.* Behind PgBouncer 1.26 or later in transaction mode, these releases can stall, so leave transaction mode.

*Two kinds of history make them reject the database.* They refuse it after an agent has started a dynamic workflow run, including a run that failed. They also refuse it after all of your servers have carried the `skills.store` setting at once, even when the setting has since been removed. Either event rules out redeploying on the current database. The remaining method is to restore the backup, which discards everything written since that backup started. If no workflow run has started yet, set `workflows.enabled` to `false` to prevent the first one.